A travel agency's IT administrator is unblocking the Claude Console for the team behind an itinerary builder. He wants the app to be able to ask Google for only what he lists.

The team uses Claude Models on Google Cloud (Anthropic managed), whose Claude Console Google treats as a third-party app. When he configures it in the Google Admin console, the **Access to Google data** step offers **Specific Google data**. Under that option, the app can request only the scopes, meaning named access permissions, that the administrator specifies. He has to specify all three of these:

* `openid`
* `email`, which is also written `https://www.googleapis.com/auth/userinfo.email`
* `https://www.googleapis.com/auth/claude.api`

These are the only scopes that the Claude Console requests. After specifying them, he clicks **Continue**, reviews the settings, and clicks **Finish**.